**Q: I have `sandbox.enabled` set to `false` in Claude Code on Linux, yet Bash commands still seem to hit filesystem restrictions. Shouldn't everything be unrestricted?**

Check whether the environment variable `CLAUDE_CODE_SUBPROCESS_ENV_SCRUB` is set to `1`. With `sandbox.enabled` at `false`, which is also its default, Claude Code runs Bash commands unsandboxed by default. There is an exception on Linux and WSL2: while `CLAUDE_CODE_SUBPROCESS_ENV_SCRUB` is `1`, some filesystem limits stay in force even though the sandbox setting is off.

Also confirm that your `false` is the value in effect. If your organization sets `sandbox.enabled` in managed settings, Claude Code uses the managed value.